Legacy zero data retention (Legacy ZDR) starts in the off state for Claude in Microsoft Foundry. It is active only for an Azure subscription on which Anthropic has enabled it. Nothing is inherited from other accounts: zero data retention (ZDR) on a Claude Console organization doesn't carry over to Foundry, and neither does ZDR on a different Azure subscription. Eligible customers request it from their Anthropic account team or Microsoft seller, subject to Anthropic's approval.